**Q: We meet the CA rules today under "Your own server certificate" with a 2,048-bit RSA root. If we set up a Claude Enterprise MCP tunnel under "Your own CA" instead, does a root like that still pass?**

It does not. The key requirement for the certificate authority (CA) differs between the two certificate options:

- **Your own server certificate:** RSA of 2,048 bits or larger, or ECDSA.
- **Your own CA:** ECDSA only, with no passphrase.

A 2,048-bit RSA root sits at the minimum that the first option accepts. Under the second option, RSA is ruled out at any size, so a larger RSA key doesn't help. You would need an ECDSA root on P-256, P-384, or P-521, and P-384 is the curve to use for a new CA.